**A tool gets disabled partway through tuning**

Imagine that one of a Claude-powered app's tools was disabled after the baseline eval run, the initial measurement of the unmodified app. Scores from the next round would no longer be comparable with that baseline, so a fresh baseline has to be taken. The same applies to a different model id or a new local stub. Eval hill-climbing catches such shifts by checking the baseline's environment fingerprint again ahead of every round's run.